Contributors who need the precise milestone dates and cutoff times for a Model Context Protocol (MCP) specification release can expect them 8 months ahead of that release, when the cycle's release managers publish them. That publication marks the start of a two-month phase lasting until Core Maintainer review opens 6 months before release. SEP-3398 (Release Cycle Updates, accepted 2026-10-14) names this phase planning.